A greenhouse-control startup hard-coded three rounds into its Python agent, so some tasks get cut short and others make needless calls. The agent lets Claude Fable 5.1 read configuration files through a tool.

The response itself tells the loop whether to go on. Run under `while True`, save `response.content` as the assistant turn exactly as returned, thinking blocks included, and exit when `stop_reason` is anything other than `"tool_use"`:

```python
while True:
    response = client.beta.messages.create(
        model="claude-fable-5-1",
        max_tokens=16000,
        betas=["mid-conversation-system-clear-at-2026-08-21"],
        tools=tools,
        messages=messages,
    )
    messages.append({"role": "assistant", "content": response.content})
    if response.stop_reason != "tool_use":
        break
    # run the requested tools and append their results here
```

The append comes before the check, so the final turn is stored as well. The `betas` entry enables turn-scoped system messages, a beta feature this loop uses for per-turn reminders.